**Building a `BatchCreateRequestParams` value in Rust**

The `BatchCreateRequestParams` builder in the Anthropic Rust SDK describes a single request that will run as part of a batch in Claude's Message Batches API. Its chain sets the model, the messages and the token limit, then ends with `.build()`. Every request in a batch takes this type, and `MessageCreateParams` is not the type to use there.

```rust
let params = BatchCreateRequestParams::builder()
    .model("claude-opus-5-6")
    .messages([MessageParam::user("Summarize Othello")])
    .max_tokens(16000)
    .build();
```